# Worked example: setting up an API package for Claude Code

A team maintains a monorepo with `packages/api`, `packages/web` and `packages/shared`, and wants Claude Code sessions on the API to carry only API-related guidance.

**Step 1: put shared rules at the root.** CLAUDE.md files hold instructions that Claude Code loads into context. The root file takes what holds for every package, such as commit conventions:

```markdown
Run package scripts from the package directory, not the monorepo root.
Prefix commit subjects with the package name, for example `api: add rate limiting`.
```

**Step 2: give the package its own file.** `packages/api/CLAUDE.md` holds conventions tied to that package's stack:

```markdown
Write database queries with the Knex query builder. Never put raw SQL strings in route handlers.
Never edit a migration after it has merged. Add a new migration instead.
```

The team commits both files so that everyone inherits them, and the API package's owner looks after the second one, as is typical. A large single tree would follow the same pattern with one file per subsystem, for instance `src/db/`.

**Step 3: add area-specific procedures as skills.** A procedure that concerns only the API goes in `packages/api/.claude/skills/`. Per-directory skills load only when they are relevant.

**Step 4: start in the package.**

```bash
cd packages/api
claude
```

At launch, Claude Code loads this directory's CLAUDE.md and those of its parent directories, which here means the root file. Nothing from `packages/web/` enters context. File access covers just the `packages/api/` subtree until more is granted, which fits work limited to one package.

**Step 5: verify.** Running `/context all` should show both files under **Memory files**. If either committed file later needs trimming, the `/doctor` checkup handles that.